Block all is a control for desktop extensions, the local MCP servers that members install in Claude Desktop. It makes extensions stop working for accounts in the organization, including extensions on the allowlist. The control is in beta, is offered on Enterprise plans only, and needs Claude Desktop 4.29.0 or later. An Owner sets it, as can a member whose custom role has **Owner access**.